**Q: We're a small shop and our job posts always carry the same company blurb and the same "how to apply" paragraph at the bottom. Will Claude keep that stuff when it drafts a new one with the Small Business plugin?**

Yes, the instructions call for keeping it. When you already have a job post, interview guide or offer letter, the job-post-builder skill in Anthropic's Small Business plugin tells Claude to mirror its section names, the order of those sections, and its tone. The skill also tells Claude to carry over any boilerplate you have established, meaning your standard repeated text. It names the company description, benefits blurb, how-to-apply language, signature blocks and legal clauses as examples, so both your blurb and your application paragraph are covered.